**Q: Our team uses Claude Code on Claude Platform on AWS, and some machines are pinned to older versions. I figured the deprecated advisor would just switch off for everyone on the cutoff date. Is that right?**

Not for every version. On Claude Platform on AWS and on Claude Models on Google Cloud (Anthropic managed), the advisor (the second model that Claude consults during a task) turns off on January 20, 2027 UTC with Claude Code v2.1.353 or later.

Anyone on an earlier version has to turn the advisor off themselves to stop using it. One way is the command:

```
/advisor off
```

Check which of your pinned machines run a version below v2.1.353, because those are the ones that need the manual step.